Before linking an Amazon S3 bucket for Enterprise Frontier Safeguards (beta) customer-owned storage, decide which Anthropic organization's workspaces will use it. Sign in to the Claude Console there, because the bucket's IAM roles accept only that organization's ID. On the Data retention page, choose **Organization** at the top and go to **Storage destinations**, where a destination means the Console's record of a bucket. To resume a dialog that you began earlier, click **Finish setup**. To begin one, click **Connect storage**.